**Decision guide: what to ask Claude for Excel, by situation**

Claude for Excel, available on all paid plans, is a sidebar that brings Claude into your spreadsheet work. Because it can read an entire workbook (each tab, each formula and the relationships between cells), one tool covers understanding, fixing and extending a model, all through plain-language requests. Match your situation to a request.

**You received a workbook that someone else built.**
Get oriented before changing anything. Type "Walk me through this workbook", or add detail: "Walk me through this workbook—what's on each tab and how do they connect?" You get a map of the data flow showing which cells feed which sheets, where assumptions are kept and how totals roll up.

**You need to know what happens if an input changes.**
Run a what-if scenario by stating the new assumption. Claude recalculates and sums up what moved across departments, totals and downstream calculations. When the user in the Claude Academy HR headcount planning tutorial wrote "Update the plan to assume 15% attrition instead of 10%. Show me what changes across departments.", the reply was a department-by-department comparison of before and after.

**You want to see the shape of the data.**
Describe the pivot table or chart in ordinary words. "Create a pivot table showing headcount by department and level, then add a stacked bar chart to visualize it" yields both objects, and Claude points out what is notable, for example the job level with the most people and where those people are concentrated.